Suppose someone types "What is quantum computing?" into a chat app backed by Claude on Google Cloud's Vertex AI. The server wraps the question in a message and puts that message into a list before calling the API. The wrapper for the person's input is called a "user" message. When Claude's answer comes back from Vertex AI, the text arrives in a wrapper of its own, called an "assistant" message.